An engineer at a real-estate analytics firm is scripting the setup of new workspaces and wants the encryption key configured in the same run. She needs to know which steps call for a different credential than the API key her other scripts use.

In a Claude Console organization, the Admin API requests for external keys change how data is protected, which makes them sensitive actions. Two calls manage the key itself:

```
POST /v1/organizations/external_keys                     # create
POST /v1/organizations/external_keys/{external_key_id}   # change
```

Assigning a key to a workspace is sensitive too. That happens when `external_key_id` is included in either of these:

```
POST /v1/organizations/workspaces
POST /v1/organizations/workspaces/{workspace_id}
```

For all four cases, her script should send an access token with the `org:admin` scope. The token is short-lived, and API keys can't perform sensitive actions by default.